The Signing in with Claude feature covers both sign-up and login. A person who already uses Claude can create an account in a developer's product with their Claude account, then log in the same way, and never has to set a new password for that product. The feature is powered by Claude Platform OAuth, in which people use their Claude account to approve what a product asks for. Because that service is still in beta, it might not suit production use.